Mei administers developer tools at a game studio. Her old `managed-settings.json` gave Claude Code extra directories to work in and set `claudeMdExcludes` for everyone. As she moves to the Enterprise Admin Console, she plans to keep a managed settings file on each workstation only to preserve those two items.

That file wouldn't preserve them. When Claude Code is managed from the console, the developer's own settings decide added directories and `claudeMdExcludes`, even if the organization keeps managed settings on the computer. The console can't set them either.

Before she removes the old file, Mei should note which directories and exclusions it contained, then ask the developers to put the ones they need into their own settings.